Marguerite maintains an older Model Context Protocol (MCP) server that sends diagnostic messages to connected clients while it imports spreadsheets. She is moving it to protocol version 2026-07-28 and wants to know how to keep announcing that ability, and whether she can still count on it.

The relevant piece is the `logging` field of `ServerCapabilities`, the object that describes what an MCP server supports. The field is present if the server supports sending log messages to the client. Its minimum form is an empty object:

```json
{
  "logging": {}
}
```

There is a warning attached. `logging` is deprecated as of protocol version 2026-07-28, under SEP-2577. It has not been removed: it remains in the specification for at least twelve months and is tracked in the deprecated features registry. Marguerite can still declare it for her import messages, knowing that the capability is deprecated.